**Reading the drops in an agent's token trajectory**

A chart of context tokens over turns reveals which Claude API feature acted and when. A step down, possibly recurring in a longer session each time the count rises past its trigger threshold again, marks a turn where old tool outputs were taken out, and that is tool-result clearing. A bigger fall means that a whole stretch of conversation was swapped for a summary, which is compaction. The difference in size follows from scope: one removes only tool results, while the other replaces the turns that contained them.